**Where the `--cloud` follow-up command can run**

The Claude Code command below, which posts a follow-up message to a running cloud session, works from any machine where you are logged in with `claude auth login`:

```bash
claude -p "your message" --cloud <session-id>
```

It is not tied to the machine that started the session. That holds for sessions on a self-hosted environment, where cloud sessions run on your organization's infrastructure (public beta on Team and Enterprise plans). The command also has account and policy requirements.